Every few days, a solo game developer copies decisions from his engine project and pastes them into his level-editor project so Claude has both pictures. He wonders whether Claude could just look for itself, and what he would be handing over.

Claude Code Projects (public beta) supports this with cross-project access. If he turns on access to the engine project, Claude in all his other projects can read its project conversation, threads, files, and instructions. In some cases it can also read the project memory, the notes Claude keeps about the project.

The access goes beyond reading: Claude can also stop, rename, archive, or restore the engine project's threads. It is available on Pro, Max, and Ultra plans and is off for each project by default. The setting is **Let Claude access this project from elsewhere** in the engine project's **Project settings > General**.